A fetch can fail in the middle of a Messages API turn on Claude Platform without failing the request. The response status is 200 (success), the failure is written into the response body, and Claude receives it and continues working on the turn. To log these cases, scan the `web_fetch_tool_result` blocks from the web fetch tool and look for an inner type of `web_fetch_tool_result_error`, as in this fragment:

```json
"content": {
  "type": "web_fetch_tool_result_error",
  "error_code": "url_not_accessible"
}
```